After each Plugin rollback, Ben's change log at a telecom company on Claude Enterprise needs a record of the Plugin's resulting state. He has been typing those entries by hand.

The response of the Update Plugin endpoint of the Plugins API, `POST /v1/organizations/plugins/{plugin_id}`, already carries that information. A successful request returns HTTP 200 with a `BetaPlugin` object whose `type` is `plugin`. Its fields include `served_version_id`, `served_version_pinned`, `latest_version_id`, `content_scan`, `components`, `owner` and `marketplace_id`. An excerpt looks like this:

```json
{
  "latest_version_id": "pluginver_01KaZmQpRsTuVwXyZ2b4c6d8",
  "served_version_id": "pluginver_01K9wPcHd4Rm2Tx8Vq6Ln3Sb",
  "served_version_pinned": true,
  "type": "plugin"
}
```

Ben's script can copy these fields straight into the log, including the served and latest version IDs side by side.